Joana works as a translator and has linked other accounts to her PicPay account. She is curious whether PicPay's plugin for Claude includes anything about those connected accounts, or only about PicPay's own products.

The tool list on the PicPay plugin's Claude marketplace page has a group for Open Finance, recognizable by the prefix open_finance_. It contains four tools:

```
open_finance_connected_accounts_list
open_finance_prepaid_transactions_list
open_finance_credit_card_transactions_list
open_finance_prepaid_balance_get
```

By name, the first concerns connected accounts, which is what Joana was looking for. Two concern transactions, one prepaid and one credit card. The last concerns a prepaid balance. These four Open Finance tools sit alongside the plugin's account, card, Pix, investment and piggy bank tools, for 17 tools in total on the listing at claude.com/marketplace/plugins/picpay.